A 3D-print farm's scheduling agent on Claude Opus 5 marks whichever message comes last for caching. That worked until the team added a one-step nudge after printer status checks; now the Claude API answers with a 400.

The nudge is a turn-scoped system message, meaning `role: "system"` with `clear_at: "next_user_message"` (beta `mid-conversation-system-clear-at-2026-08-21`, same models and platforms as mid-conversation system messages). Messages of this kind are not cache-eligible, and attaching `cache_control` to one is rejected. The breakpoint, which marks the end of the prefix to cache, goes on the user turn just before it:

```json
// the last entry is the reminder, so mark the user turn ahead of it
messages[-2].content[-1].cache_control = {"type": "ephemeral"}
```

The reminder is sent unmarked. It renders for one turn and should then be left in the history, where it remains part of the prefix.